**Q: Suppose two opportunities come out even in the `ai-readiness` ranking. I believe the company closer to exit wins the tie. Correct? And what gets ranked in the first place?**

Broadly correct, with a specific threshold. The `ai-readiness` skill in Anthropic's anthropics/financial-services repository breaks ties in favor of opportunities with less than 18 months of hold period remaining, since those need to move now or not at all.

The ranking stacks every leverage point from every portfolio company into one list, using three criteria. Dollar impact is annualized EBITDA contribution, meaning cost out plus revenue lift, net of tool cost. Speed to value is the months to the first measurable result. Probability is discounted for data quality, change management risk and management team capability.